A developer looking for a dated version string or an alias for Claude Opus 5.6 will find neither, because the model has one fixed ID. Five platforms list the same value: the Claude API, Claude Models on Google Cloud (Anthropic managed), Claude Models on Google Cloud (Google managed), Claude Platform on AWS and Microsoft Foundry. That value is:

```text
claude-opus-5-6
```

Amazon Bedrock's `bedrock-runtime` endpoint uses a longer, prefixed ID.